**Edit or Write hooks block one-step artifact updates in Claude Code**

A Claude Code session with a `PreToolUse` hook or a mod on the `Edit` or `Write` tool can't use one-step updates, where a publish carries a small change to the artifact's file along with it. If Claude attempts one anyway, the publish doesn't happen and the file is left unmodified. The Artifact tool reports this with a message starting `Refusing to apply edits to <path>: a hook is configured for file edits in this session`.